`metadata` on a Claude Managed Agents agent is an object of arbitrary key-value pairs. It is optional, as are two string fields: `system`, which contains the system prompt, and `description`, which describes the agent. This body for `POST /v1/agents` uses all three beside the required `name` and `model`:

```json
{
  "name": "Docs reviewer",
  "model": "claude-opus-5-6",
  "system": "You review pull requests that change documentation.",
  "description": "Reviews documentation changes",
  "metadata": {"team": "docs"}
}
```